To show "who did what" cards in an intranet widget, a front-end developer at a furniture maker needs a mock of the data before the back end is ready. She has been guessing field names.

The Compliance API Activity Feed (`GET /v1/compliance/activities`) wraps its activities in a `data` array, beside three top-level paging fields: `has_more`, `first_id`, and `last_id`. A real-shaped fixture looks like this:

```json
{
  "data": [
    {
      "id": "activity_01DeFgHjKmNpQrStUvWxYzAb",
      "created_at": "2026-04-10T08:09:10Z",
      "organization_id": "org_01Wv6QeBcDfGhJkLmNpQrSt8",
      "organization_uuid": "abcdef01-2345-6789-abcd-ef0123456789",
      "actor": {
        "type": "user_actor",
        "email_address": "user@example.com",
        "user_id": "user_01TuVwXyZaBcDeFgH2JkLmN4",
        "ip_address": "192.0.2.34",
        "user_agent": "Mozilla/5.0..."
      },
      "type": "claude_chat_created",
      "claude_chat_id": "claude_chat_01CdEfGhJkMnPqRsTuVwXyZa",
      "claude_project_id": "claude_proj_01KGp4eZNug9ri4kE35RSppq"
    }
  ],
  "has_more": true,
  "first_id": "activity_01DeFgHjKmNpQrStUvWxYzAb",
  "last_id": "activity_01DeFgHjKmNpQrStUvWxYzAb"
}
```

The card's name line can come from `actor.email_address`, which a `user_actor` carries, its verb from the top-level `type`, and its time from `created_at`. Fields such as `claude_chat_id` and `claude_project_id` identify what the event touched.